**Q: Hi! I'm building a little admin screen with a role dropdown. What roles exist for a Workspace in Anthropic's beta Workspaces API, and how are they spelled?**

The beta Workspaces API on the Claude platform defines the roles in a type called `BetaWorkspaceRole`, which has five string values:

- `"workspace_admin"`
- `"workspace_billing"`
- `"workspace_developer"`
- `"workspace_restricted_developer"`
- `"workspace_user"`

Every value starts with `workspace_` and is written in lowercase with underscores. Note that `"workspace_developer"` and `"workspace_restricted_developer"` are separate roles. The API also has a narrower type, `BetaNoBillingWorkspaceRole`, which holds four of these values and leaves out `"workspace_billing"`.